`slack_read_thread`, `slack_read_channel` and `slack_read_user_profile` are the three tools that the slack-search skill uses once relevant Slack messages have been found. The skill belongs to the partner-built Slack plugin in the GitHub repository anthropics/knowledge-work-plugins. `slack_read_thread` fetches the full thread context for any threaded message. `slack_read_channel`, given `oldest`/`latest` timestamps, reads the surrounding messages for context. `slack_read_user_profile` identifies who a user is when that user's ID appears in results.